A finance partner must decide whether to renew an AI coding budget, and she asks the engineering director what numbers another company has used to show a payoff.

The director cites Niklas Gustavsson, Spotify's Chief Architect and VP of Engineering, from the Office Hours interview with Anthropic's Boris Cherny. Gustavsson said measuring return on investment (ROI) had been relatively easy, with very clear signals. He gave two metrics about pull requests (PRs), the code changes that are proposed for merging.

First, Spotify was seeing a "75% plus improvement in PR frequency" that it could directly attribute to AI tooling. Second, he said he thought 73% of PRs were by then directly attributed as AI-authored. The director adds Gustavsson's own limit on these figures: Spotify still wanted to connect them to user value and revenue.